**Signing in to a gateway on the university's own public addresses**

Dr. Okafor administers computing for a university department. The university owns a block of public IPv4 addresses and numbers its internal servers from it, including the machine that hosts the gateway researchers use with Claude Code. She wants staff to be able to sign in to that gateway from their terminals.

The fitting control is the `gatewayInternalNetworks` managed setting, added in Claude Code 2.1.268 (September 10, 2026). It let administrators allow `/login`, Claude Code's sign-in command, to a Claude apps gateway on their organization's own public IPv4 block.

Since `gatewayInternalNetworks` is a managed setting, it is Dr. Okafor's to configure as administrator. It was described for public IPv4 addresses that belong to the organization itself, which matches her university's block. Researchers can confirm their version with `claude --version`.